A screenwriting feedback service wants a "get my original draft back" button. Writers' PDFs were uploaded through the Claude Platform Files API so Claude could comment on them, and the developer assumes the same storage can hand them back.

It can't. The Files API, which stores files that Messages API requests reference by `file_id`, permits downloads only of files created by the code execution tool or by skills. User-uploaded files aren't downloadable, so the service has to keep its own copy of each draft for that button.

Downloading does work for a scene breakdown that the code execution tool wrote. In the Python SDK (0.124.0 or later, no beta header), `client.files.download` returns a content object, and `write_to_file` saves it locally:

```python
file_content = client.files.download("file_011CNha8iCJcU1wXNR6q4V8w")
file_content.write_to_file("output.txt")
```

The Files API isn't available on Amazon Bedrock or Google Vertex AI.